**How to create a workspace and then fill it with Managed Agents resources in Terraform**

With the beta Anthropic Terraform provider on the Claude API, a new workspace and the Claude Managed Agents resources inside it need two separate configurations. Sign-in happens before planning and the credential fixes the workspace, so one apply can't do both jobs.

1. Write a first configuration for organization resources, and create the workspace with `anthropic_workspace`. The same family includes `anthropic_workspace_member`, `anthropic_service_account`, `anthropic_workspace_service_account`, `anthropic_federation_issuer`, `anthropic_federation_rule`, `anthropic_federation_rule_workspace` and `anthropic_external_key`.

2. Obtain a credential that acts in the new workspace. One route is a login:

```
ant auth login --profile <new name> --workspace-id <id>
```

The other route is a federation rule for that workspace, created by the first configuration. If you choose the rule, that configuration must also declare an `anthropic_workspace_service_account` that adds the rule's service account to the workspace.

3. Write a second configuration for the Managed Agents resources, and give its provider block a `workspace_id`:

```hcl
variable "organization_id" {
  type = string
}

variable "workspace_id" {
  type = string
}

provider "anthropic" {
  organization_id = var.organization_id
  workspace_id    = var.workspace_id
}
```

4. Run the second configuration with the credential from step 2. Here `workspace_id` is a guard: should the credential act in any other workspace, the provider stops.

Review later plans for the first configuration carefully. Destroying the workspace archives it permanently and ends its API keys.